# Which request deletes a Message Batch on your platform?

A Message Batch that has finished processing can be deleted on the Claude API, on Claude Platform on AWS, or on Google Cloud (Anthropic managed). Each uses the DELETE method and a URL ending in `/v1/messages/batches/` plus the batch ID. The host and the credentials differ. The endpoint lists two headers, `anthropic-version` and `anthropic-workspace-id`, each an optional string.

**If you call the Claude API directly,** send your API key as a bearer token:

```bash
curl https://api.anthropic.com/v1/messages/batches/$MESSAGE_BATCH_ID \
    -X DELETE \
    -H 'anthropic-version: 2026-10-21' \
    -H "Authorization: Bearer $ANTHROPIC_API_KEY"
```

**If you use Claude Platform on AWS,** sign the request with SigV4 using your AWS credentials. The region is part of the hostname, and the workspace ID goes in a header:

```bash
curl https://aws-external-anthropic.$AWS_REGION.api.aws/v1/messages/batches/$MESSAGE_BATCH_ID \
    -X DELETE \
    -H 'anthropic-version: 2026-10-21' \
    --aws-sigv4 "aws:amz:$AWS_REGION:aws-external-anthropic" \
    --user "$AWS_ACCESS_KEY_ID:$AWS_SECRET_ACCESS_KEY" \
    -H "x-amz-security-token: $AWS_SESSION_TOKEN" \
    -H "anthropic-workspace-id: $ANTHROPIC_AWS_WORKSPACE_ID"
```

**If you use Google Cloud (Anthropic managed),** the project and the workspace ID both sit in the URL path, and the bearer token is printed by gcloud from application-default credentials:

```bash
curl https://claude.googleapis.com/v1/projects/$ANTHROPIC_GOOGLE_CLOUD_PROJECT/locations/global/workspaces/$ANTHROPIC_GOOGLE_CLOUD_WORKSPACE_ID/invoke/v1/messages/batches/$MESSAGE_BATCH_ID \
    -X DELETE \
    -H 'anthropic-version: 2026-10-21' \
    -H "Authorization: Bearer $(gcloud auth application-default print-access-token)"
```

The workspace is the detail that moves the most between the three: it is absent from the Claude API request, a header in the AWS request, and a path segment in the Google Cloud request.